A student's tool lets Claude open files under his course folder. To stop requests from climbing out of that folder, he rejects any filename containing two dots and considers the job finished.

What he is guarding against is path traversal, where a path parameter escapes the root directory it is joined to. The security reference of the `build-mcpb` skill, in Anthropic's `mcp-server-dev` plugin, calls it the #1 bug in local MCP servers and warns against his exact fix: checking only `String.includes("..")` misses encoded and symlink-based escapes.

Its rule is that whenever a server takes a path parameter and joins it to a root, it should resolve the result and check containment. In TypeScript, `resolve` from `node:path` normalizes the path and `relative` shows whether the result left the root; in Python, `resolve()` and `is_relative_to` from `pathlib` do that work.